Three Fable models (Claude Fable 5, 5.1, 5.2), three Mythos models (Claude Mythos 5, 5.1, 5.2), seven Opus models (Claude Opus 4.5, 4.6, 4.7, 4.8, 5, 5.5, 5.6), four Sonnet models (Claude Sonnet 4.6, 5, 5.5, 5.6) and Claude Haiku 5.5 add up to 18. That set supports `output_config.effort`, which controls tokens spent per Messages API response, on three platforms alike: Microsoft Foundry (hosted on Anthropic) and both the Anthropic managed and Google managed offerings of Claude Models on Google Cloud.